**Q: What kinds of wrong answers does k12-check-for-understanding need, and how specific is the follow-up advice?**

Anthropic's `k12-check-for-understanding` skill covers both in its cross-cutting checklist. Among the distractors, which are the wrong answer choices drawn from documented student errors, one must be a prerequisite gap and one must be an on-grade confusion. The teacher guide routes each likely response to a next instructional step, and the checklist says that no two rows may route alike. Each next step also has to name something concrete: a sub-skill, a representation, or a task type.